**Worked example: sorting Reprise tool names into groups**

Reprise is a Claude marketplace plugin whose listing says that it creates interactive product demos by injecting demo data and capturing screens. This exercise practices recognizing three groups among its tools that begin with the prefix `clone_`: debugging tools, request tools and snippet tools. The method is to read the word that follows the prefix.

Consider five names from the listing:

```
clone_request_set_active
clone_debug_routes
clone_snippet_compare_routes
clone_request_content_write
clone_snippet_write
```

The first name has `request` in second position, so it is a request tool. The second and third names both end in `routes`, but they belong to different groups: `clone_debug_routes` is a debugging tool and `clone_snippet_compare_routes` is a snippet tool. The last two names share the ending `write` and split in a similar way, with `clone_request_content_write` among the request tools and `clone_snippet_write` among the snippet tools. The ending of a name therefore does not identify its group, while the second word does.

Each group can then be completed from the listing. The debugging group adds `clone_debug_start`, `clone_debug_stop` and `clone_debug_errors`, for four tools in total. The snippet group adds `clone_snippet_read`, which brings it to three. The request group adds `clone_request_analyze`, `clone_request_content`, `clone_request_get` and `clone_request_search`, making six. Within that last group, `clone_request_content` and `clone_request_content_write` are two separate entries.